**429 `enforced_spend_limit_reached`**

`enforced_spend_limit_reached` is a 429 error from the Claude API that concerns your own organization: it has reached the monthly spend cap of its usage tier. In Claude Platform linked billing (beta), where requests can be billed to a customer, the customer's spend cap for your app isn't the cause, and the customer can't fix it. Request a higher monthly spend cap, or wait until the next month begins (UTC). Sending the request again doesn't help, even as a request that you pay for.